**Worked example: from PDB entries to `controls/panel.fasta` in Binder Gauntlet**

The PD-L1 sample of the binder-gauntlet skill (anthropics/life-sciences) builds its control panel entirely from public sequences. The script `fetch-sample.sh` downloads the entries. Writing `controls/panel.fasta` from them is Claude's step in the workflow, and each record states its chain and residue range. Taking five of the entries in turn shows which control comes from which chain.

**4ZQK** yields two controls. Its PD-1 chain gives the human PD-1 ectodomain, the natural-partner positive. The same chain is shuffled during the session into a sequence of identical composition, which becomes the "no fold" negative.

**5IUS** yields one. Its PD-1-variant chain is an engineered high-affinity PD-1 variant, the far tighter positive.

**1BRS**, the barnase–barstar complex, also does double duty. One barstar chain on its own is the "folded, unrelated" negative. Both chains together, barstar with barnase, form the ceiling control on a different target.

**6DG6** supplies the Neoleukin-2/15 chain, a de novo miniprotein that binds another human receptor. It is one of two format-matched negatives.

**3MZW** supplies the other format-matched negative, its affibody chain, which is directed against another receptor.

These five entries therefore account for two positives, four negatives and the ceiling. The file `controls/README.md`, written by the script, lists which chain of which entry is which control and what each is for.